The `--format '{{.Label "cma-server.session"}}'` option makes `docker ps` print the session ID behind each sandbox container in the self-hosted Claude Managed Agents Compose stack, a development setup with 10 workers. When all of those workers are busy, the output tells you which sessions hold them, and you archive each one you don't use:

```bash
docker ps --filter label=cma-server.sandbox --format '{{.Label "cma-server.session"}}'
ant beta:sessions archive --session-id <session-id>
```

Run the `docker ps` line in your `docker compose` terminal and the archive line in the terminal set up for `ant`. The blocked session is absent from the output because it has no container yet.